A hobbyist adds his new plugin to the bottom of a community's `.claude-plugin/marketplace.json` and opens a pull request. The check flags the position of his entry, and it also flags that another entry already uses the name that he chose.

Both messages come from the `validate-plugins` GitHub action in `anthropics/claude-plugins-community`, which applies numbered policy rules called invariants. Invariant I1 requires the `plugins[]` array to be alpha-sorted by `name`. Invariant I2 forbids duplicate `name` values. He fixes both by picking an unused name and moving the entry to its alphabetical place.

The two differ in severity by default. The `warn-invariants` input, which lists the codes treated as WARN instead of ERROR, defaults to `"I1 I3 I5 I8"`. It covers the sort order but not the duplicate name.